Organization attribution on the Claude API works at the level of the caller: Anthropic ties each request to the organization that sends it. This also covers "end customers", meaning the customers who use Claude through a company's product or platform. Their requests arrive under that company's organization together with the company's own traffic, and this holds even when the product never shows them the name Claude.